**Q: I remember hearing that etoro's agents caught a batch of hidden problems, but only after customers started complaining. Is that how it went?**

The order was the reverse. Anthropic's case study on etoro, the trading and investing platform, reports that the first automated monitoring sweep flagged 25 hidden issues before a single user noticed them. The case study tells this alongside a story about speed: when an etoro team asked for a capability that didn't exist yet, the agent shipped it the same day. etoro's internal agents are built on Claude Code. Customer reports were one of the ways production issues surfaced at etoro before the agents, together with manual log checks.